**Dividing Diligence Work Between Extraction Tools and Judgment: The ai-tool-handoff Skill**

The corporate-legal plugin in Anthropic's claude-for-legal GitHub repository includes a skill named ai-tool-handoff. It detects whether the team uses Luminance, Kira or a similar bulk-review tool, meaning software that extracts clauses from large sets of contracts. When such a tool is in use, the skill passes high-volume clause extraction to it and then checks the quality of what comes back. How much checking happens depends on a trust level recorded in `~/.claude/plugins/config/claude-for-legal/corporate-legal/CLAUDE.md`, the plugin's practice-level configuration file.

The design rests on the skill's own assessment of these tools. In its view, Luminance and Kira excel at reading 500 contracts and finding every change-of-control clause. It rates them as less good at judgment, for example at deciding whether a given change-of-control provision is actually triggered by the structure of the deal at hand.

Two kinds of event call for the skill. One is a user saying "send to Luminance", "bulk review" or "AI extraction". The other arises within the plugin, when the diligence-issue-extraction skill reaches a high-volume category.

Once invoked, the skill loads four settings from the "AI-assisted review" part of the CLAUDE.md file: which tool is in use (Luminance, Kira or none), which clause types the tool is used for, the trust level (use as-is, spot-check or full re-review), and the handoff process, which says who loads documents and who performs QA. A team whose file records no AI tool gets nothing from the skill. It becomes a no-op, and all the work goes directly through diligence-issue-extraction.